Plus AI MCP, a Claude marketplace plugin for PowerPoint work, can locate PowerPoint files that already sit in a user's Plus AI workspace and put them to use. It also offers slide previews, with one condition attached: previewing works only in compatible Claude interfaces.